An MCP app that authenticates with a static bearer cannot be listed in the directory, because that method is limited to private deployments. To be submitted, the server has to use OAuth or be authless, which is written `none`. Tool `annotations` and 3–5 screenshots in PNG format are needed as well. These conditions come from the `build-mcp-app` skill in Anthropic's `mcp-server-dev` plugin, which covers MCP servers with in-chat widgets.